Three short tests can be run on a Zoom Video SDK Web app before deep debugging. One confirms a single end-to-end success of token issuance and the join flow. Another confirms that publishing and subscribing to audio and video finishes with the callbacks that are expected. The last confirms that leaving and rejoining leaks neither listener state nor stream state. The Zoom plugin for Claude calls these its "Quick Probes" in the "Video SDK Web 5-Minute Preflight Runbook".